Before any file gets written, Oren, a data engineer, wants three things examined: its size, its location and its contents. He is about to have the second check rely on the first one's answer.

The hook-development reference "Advanced Hook Use Cases", in the plugin-dev toolkit for Claude Code, advises otherwise. It states that hooks run in parallel, so each should be designed to be independent of the rest. Its example places two command hooks (scripts) and one prompt hook (a prompt for the LLM) on `PreToolUse` with matcher `"Write"`:

```json
{
  "PreToolUse": [
    {
      "matcher": "Write",
      "hooks": [
        {
          "type": "command",
          "command": "bash check-size.sh",
          "timeout": 2
        },
        {
          "type": "command",
          "command": "bash check-path.sh",
          "timeout": 2
        },
        {
          "type": "prompt",
          "prompt": "Check content safety",
          "timeout": 10
        }
      ]
    }
  ]
}
```

All three run simultaneously, which reduces total latency. Oren rewrites his path check so that it needs nothing from the size check.